`events` is the body array of the Send Events endpoint (`POST /v1/sessions/{session_id}/events`) in Claude Managed Agents, a beta of the Claude API. It accepts seven kinds of event:

- a user message, `user.message`
- an interrupt, `user.interrupt`
- a tool confirmation, `user.tool_confirmation`
- a custom tool result, `user.custom_tool_result`
- an outcome definition, `user.define_outcome`
- an agent-toolset tool result, `user.tool_result`, valid only on `self_hosted` environments
- a system message, supported only on models that accept mid-conversation system messages